**The Key Vault Crypto Service Encryption User role in Azure CMEK setup for Claude**

"Key Vault Crypto Service Encryption User" is the Azure role that gives Anthropic's service principal access to a customer-managed encryption key (CMEK) in Azure Key Vault. With the Azure CLI, you look up the vault's resource ID first and then create the assignment. The scope ends in `/keys/<your-key-name>`, so it covers the single key and not the whole vault.

```bash
VAULT_ID=$(az keyvault show --name <your-vault-name> --query id -o tsv)

az role assignment create \
  --role "Key Vault Crypto Service Encryption User" \
  --assignee-object-id <sp-object-id> \
  --assignee-principal-type ServicePrincipal \
  --scope "${VAULT_ID}/keys/<your-key-name>"
```